An AI optimizer proposes experiments to lower the Claude cost of a genealogy research assistant. Its proposals read "try lower effort, might help", which no result could ever contradict.

The fix is to make the optimizer predict before it measures. Each round's proposal must carry, for every cell (each configuration tested that round):

- a point estimate and an 80% interval on score;
- a point estimate and an 80% interval on cost.

The proposal also names falsifiers, statements of the form "if X happens, the lever is dead; say so". For the genealogy assistant, one might be that a prompt edit meant to remove duplicate lookups leaves the number of tool calls unchanged.

The developer adds these fields to the proposal template and rejects any round submitted without them. Measured outcomes are then compared with the intervals once the round finishes.